`agents/`, `environments/` and `claude-lock.json` are the repository locations where Claude API agents and environments are best kept. From there the Anthropic CLI syncs them, whether a developer triggers it by hand or a CI pipeline does:

```sh
ant apply
```

Inspection of these resources happens from a terminal, also with `ant`, and not from application code.